**How to validate a Zoom Video SDK token backend and its clients**

These steps follow the Video SDK Token Contract Test Spec, a reference file in the video-sdk skill of the partner-built Zoom plugin in Anthropic's knowledge-work-plugins repository. The work has two parts: assertions against the backend that issues tokens, and a smoke test (a short end-to-end check) on the clients.

**Backend: assert four things**

1. Signing uses `ZOOM_VIDEO_SDK_KEY` and `ZOOM_VIDEO_SDK_SECRET`, both taken from server config.
2. The token's TTL, or time to live, is short-lived and policy-compliant.
3. No secret material is exposed in the response.
4. Invalid input produces a structured 4xx error payload, 4xx being the HTTP status range for client errors.

All four assertions are required.

**Know the required inputs**

A token request needs two fields. `sessionName` is the session or topic identifier used to join, and `userName` is the name displayed for the participant in the session. Both come into play in the first step of the client test.

**Clients: run the smoke test on every platform**

1. Request a token, keeping the same `sessionName` pattern and supplying a unique `userName`.
2. Join the session with the token that the backend returned.
3. Confirm the join success callback or event.
4. Start local media, then verify the participant state event.
5. Leave the session and verify the cleanup callback or event.

Steps 3, 4 and 5 each end in a callback or event to check, covering the join, the participant state and the cleanup in that order.